**I hit my 5-hour limit mid-task, yet Claude Code kept going and said "wrapping up". Is that free extra usage?**

Not quite free. When your claude.ai plan's 5-hour usage limit is reached partway through a task, Claude can continue for a short while to get to a stopping point. This runs on a wrap-up allowance, and that work is counted against your weekly limit. While it's in use, the line below the prompt starts like this:

```text
Usage limit reached · wrapping up · limit resets 3:45pm · clau.de/wrap-up
```

Once the allowance runs out, you have two ways forward: run `/usage-credits` at the Claude Code prompt, or wait until the limit resets. Eligibility and how often the allowance applies are covered in the Help Center article "Claude Code Wrap-Up Allowance".